Six tools on a Claude marketplace listing carry the prefix `clone_request_`. Two have "content" in their names, `clone_request_content` and `clone_request_content_write`. The other four are `clone_request_analyze`, `clone_request_get`, `clone_request_search` and `clone_request_set_active`. Together they make up the clone request tools of a plugin that injects demo data and captures screens to create interactive product demos, and that plugin is Reprise.